Every Monday, the founder of an online plant nursery exports last week's orders and stares at the spreadsheet, trying to spot what moved. He would like something that reads the file and tells him.

The launch-your-agent skill for Claude Code has a match in its examples bank of Claude Managed Agents archetypes: "Data analyst", based on Anthropic's data_analyst_agent cookbook. Its v0, the first version to build, takes a CSV or export and produces a narrative HTML report with charts covering what's interesting and what changed.

The bank lists three next directions once that works. The agent can run as a weekly scheduled deployment against a fresh export, which fits his Monday habit. It can live in Slack through the slack_data_bot pattern, where someone @mentions the bot with a CSV. Or his own app can embed the report.